Threads in a Claude Managed Agents (beta) session pause independently as their combined spend reaches one shared cap. What a thread costs is priced at that thread's own served model. The cap covers all of the session's threads together and is called the session budget. Budget amounts are in cents: a value of "500" sets a cap of $5, not $500.